When responses to a form have been collected, a user can have Claude aggregate and analyze them right in the chat. An existing form can also be examined in conversation, with Claude analyzing how it is structured and how it branches. Both abilities are provided by the Ninout connector, the official Claude marketplace plugin for the platform behind Ask One, CREATIVE SURVEY, and Fan Fan Fan.